**A colleague listed three ways to watch Claude Code usage: the Console dashboard, OpenTelemetry, and some analytics API. How does the API compare with the other two?**

The API is the Claude Code Analytics API, part of Anthropic's Admin API, and it sits between the other two options. Compared with the basic Analytics dashboard in the Claude Console, it gives you more detail. Compared with the OpenTelemetry integration, it avoids that integration's complexity.

Pick it when the dashboard doesn't show enough and you would rather not take on OpenTelemetry. You call `/v1/organizations/usage_report/claude_code` with Admin API credentials and get daily aggregated metrics for one day per request. The data is not instant: metrics can be delayed by up to 1 hour.